The design team at Hana's architecture firm spent weeks on the company's capabilities presentation. Now Hana has to add three slides about a new library project, and she worries that her additions will look pasted in or disturb the careful formatting around them.

Brightdeck, a plugin that creates PowerPoint presentations inside Claude, also works on decks that already exist. It can add slides to a deck someone already has, and it can edit existing decks. Its Claude marketplace listing says new slides match the existing fonts, colors and layouts, "so the rest of the presentation stays exactly as your team built it." Among its features the listing names adding new slides to an existing PowerPoint without breaking its design.

Hana can ask Brightdeck to add the library slides to the firm's current deck, with no need to rebuild the presentation.